**Q: `resolved to the shared checkout` error in Claude Code. Meaning? Fix?**

Your Claude Code session is isolated in a worktree, and Claude tried a command that would run in the main checkout, which the message calls the shared checkout. Claude Code refuses it. The same refusal covers a command that would run in another worktree inside the main checkout. The message describes the command's working directory with one of two phrases, `resolved to the shared checkout` or `is in a different worktree`.

There is nothing for you to fix, because the message tells Claude how to proceed. If you want the command to act on the main checkout, run it yourself in a terminal outside the session.